Before a workspace can keep its Sealed Safety Data in your Amazon S3 bucket, a setup test in the Claude Console has to pass. Three pieces of cloud work come first: changing your cloud organization's policies so select external accounts get access, creating the bucket along with its encryption key, and creating roles that let Anthropic reach the bucket. The fourth step is connecting the bucket in the Console and running the test. This sequence is the Console method for customer-owned storage in Enterprise Frontier Safeguards (EFS, beta).